Oskar runs workshop registrations through a Model Context Protocol (MCP) server and keeps receiving mistyped email addresses and seat counts like 400. He has been checking each value by hand.

Form mode elicitation lets the server describe each field in `requestedSchema`, which clients can use to validate input before sending. A string property can carry `title`, `description`, `minLength`, `maxLength`, `format` and `default`, and the supported formats are `email`, `uri`, `date` and `date-time`. A number property has type `"number"` or `"integer"` and accepts `minimum`, `maximum` and `default`. A boolean property has type `"boolean"` with `title`, `description` and `default`.

```json
{
  "type": "object",
  "properties": {
    "email": { "type": "string", "format": "email", "maxLength": 50 },
    "seats": { "type": "integer", "minimum": 1, "maximum": 4, "default": 1 },
    "lunch": { "type": "boolean", "title": "Stay for lunch", "default": false }
  }
}
```